**I'm the one who filed the copyright report about a Claude user, and I disagree with what Anthropic decided. Where do I go from here?**

Look at the decision notice that Anthropic sent you. It explains the review options available to you as the person who filed the report. This path differs from the one for the other side of the dispute: a Claude user whose content or account was acted on because of a copyright report can submit an appeal or, where available, a counter-notification. For you as the filer, the decision notice is the place where your options are set out.